True discretionary bonuses are described by the wage-hour-qa skill, in the employment-legal plugin of Anthropic's claude-for-legal repository, as a narrow category under 29 U.S.C. §207(e)(3). Such bonuses are among the exclusions from the FLSA regular rate used for overtime. The skill says two things must both lie within the employer's sole discretion: the fact that the bonus is paid at all, and its amount. Both are determined at or near the end of the period.